A school office administrator often receives PDF forms that have blank lines and boxes but nothing to click into, and he wants to know whether Claude's handling of them was ever addressed. These are non-fillable forms, and Anthropic's PDF skill previously struggled with them. The difficulty was that Claude had to place text at exact coordinates with no defined fields to guide it. Anthropic reported in March 2026, in its announcement of skill-creator enhancements, that evals isolated the failure. Evals are tests that check Claude does what is expected for a given prompt. Anthropic then shipped a fix that anchors positioning to extracted text coordinates. It offered the case as an example of using evals to test and improve a skill.